**Q: Thinking of Claude Opus 5.5 at `low` with a Claude Fable 5.1 advisor as backup. Has that exact combo been measured?**

It has, on the Chartography benchmark, and it went badly. Claude Opus 5.5 at `low` effort was the executor, the model that runs the task and decides when to ask for help. It called its Claude Fable 5.1 advisor on just 1 of 300 tasks.

Cost was about the same as running Opus 5.5 alone. The score was 61.7, which is 7 points below Opus 5.5 alone at the same effort, a gap beyond run-to-run noise.

That is one benchmark, so test your own tasks and track how often the executor consults. The advisor tool is a beta feature, and an advisor helps only when consulted.